**Which directory should a Claude agent save results to if my backend needs to fetch them afterward?**

Use `/mnt/session/outputs/`. In Claude Managed Agents (beta), files that the agent writes there become available through the Files API, scoped to the session. To list them, filter by `scope_id`, which requires the `managed-agents-2026-04-01` beta header. In the Python SDK:

```python
files = client.beta.files.list(
    scope_id="sesn_abc123",
    betas=["managed-agents-2026-04-01"],
)
content = client.files.download(files.data[0].id)
content.write_to_file("output.txt")
```

Outputs show up shortly after the agent finishes writing them, sometimes a few seconds after the session goes idle. If one is missing, wait briefly and list again. A file that appears in the list has finished uploading.